**Q: Our Claude integration is slower and pricier than we'd like. I assumed the only fix was swapping to a different model. Is that right?**

Swapping models is one option, but tuning effort often works better. Several Claude models support an effort parameter, a setting that trades intelligence for speed and cost. If your model is among them, you can shift that balance while staying on the same model. Begin at the recommended effort level for your model, and then adjust it according to your evals, the tests that measure results on your use case. Check first that your particular model supports effort, since the parameter is offered on several Claude models.